**Where the commerce-agents rules on refusals, tool lists and server binding are written down**

A developer who wants to know how Anthropic's reference shopping and merchant agents report a refused tool call, what decides which tools they expose, or which address their MCP servers bind to will find all three answers under one heading: "Refuse in the result, and keep the surface fixed". These are rules enforced in code by the agents in anthropics/commerce-agents. The heading belongs to a skill shipped in that repository's commerce-builder plugin for Claude Code, and the skill is named `commerce-trust-safety`.